The `licenses:` list in the `legal-builder-hub` plugin's `allowlist.yaml` is seeded by the `cold-start-interview` skill according to deployment context, meaning how installed skills will be used. For the first two contexts the seeds are:

```
Personal:      MIT, Apache-2.0, BSD-2-Clause, BSD-3-Clause, ISC, CC0-1.0
Firm-internal: Personal plus LGPL-2.1-only, LGPL-3.0-only, MPL-2.0
```

The skill calls the three Firm-internal additions file-level copyleft and says they are "fine when you're not distributing."